**How would I get conversation transcripts pushed to my archive as they happen, without blocking anybody?**

Use Inference hooks, available to Claude Enterprise organizations, for real-time transcript archival. Anthropic sends each governed request's transcript to your AI security server, the HTTPS service you operate for verdicts. Have the server store every transcript on arrival and always answer with an allow:

```json
{"action": "allow"}
```

Because the verdict is never a deny, inference proceeds normally. This is a push-based alternative to polling the Compliance API: here Anthropic calls your server, whereas with the Compliance API you call Anthropic's API to retrieve data after the fact.